Two developers at a podcast hosting startup disagree about a dependency. Their Python show-notes generator reaches Claude through Google's cloud, and each has written down a different install line.

Both lines are real, because the Anthropic Python SDK supports two Google Cloud offerings that differ in who manages them. Each has its own pip extra, the optional add-on named in brackets after the package:

```bash
# Claude Models on Google Cloud (Google managed)
pip install "anthropic[vertex]"

# Claude Models on Google Cloud (Anthropic managed)
pip install "anthropic[google_cloud]"
```

If the startup uses the Google managed offering, `vertex` is the extra to install. If it uses the Anthropic managed offering, the extra is `google_cloud`, spelled with an underscore. Finding out which offering their account uses settles the disagreement.